**We manage Windows user rights centrally. Is there any assignment that could interfere with Claude Desktop on 3P?**

Check **Log on as a service**. When an organization assigns this Windows user right through Group Policy or MDM, the policy can keep Claude's virtual machine from starting. That virtual machine is what Claude Desktop on third-party (3P) runs on the device for tasks, where Claude works with local files and tools. On a Windows device where a security policy blocks it, tasks can still start, but the shell commands that Claude runs in them fail. Review how you assign this right before the rollout.